**Q: My MCP App shows search results, sometimes thousands of rows, and big result sets stop it rendering in Claude Desktop. How do I restructure this without hiding data from users?**

Send less in the first tool result and load the rest later. In claude.ai and Claude Desktop, a result above approximately 150,000 characters goes to the sandbox filesystem when Claude's code execution sandbox is active, and the app gets a file pointer it can't hydrate from. Two techniques keep you under that size:

- **Pagination:** return a summary or only the first page of rows, and let the user ask for more in follow-up interactions.
- **On-demand details:** have the widget make its own tool calls, known as app-initiated tool calls, to pull in more data as the user explores.